A DevOps engineer is tidying her branch of Anthropic's Rust client library. It includes a tweak to an automation workflow, an updated statistics file, and a comment reading "hand-written below." She checks what should go in.

The CLAUDE.md of anthropics/anthropic-sdk-rust says the code generator also writes `REVIEW.md`, workflows under `.github/workflows`, and all of CLAUDE.md except "This repository's own rules". Contributors avoid editing a generated workflow, because a change tends to conflict with the next codegen push. They don't commit `.stats.yml`, `scripts/mock-spec.json.gz` or any other file only the generator writes, since those conflict with the next codegen push too.

Her comment also goes. Contributors don't add comments that mark code as hand-written or as generated, and they remove one from a block they are already editing.